**Q: A user got through our SSO login and then Claude showed "Access managed by your organization". They started from the Okta tile. What's going on?**

That page appears when the identity provider is set to "Only people in its SCIM directory" and its directory doesn't list the person. People the directory doesn't list don't see the identity provider after entering their email address, but they can still reach it in two ways: from its tile in the identity provider's app dashboard, or from Claude Desktop's one-click sign-in. Either way, they're refused after signing in, on the page your user saw.

The setting is part of split domains, which let one domain use several identity providers. They're in beta for parent organizations enrolled in centralized management, on Enterprise plans and Claude Platform.